A deck's theme, a user's heading styles and the formatting around an edit are all things a person may want preserved when Claude works in a file. Anthropic says Claude builds from that theme, follows those heading styles and does not disturb the surrounding formatting. The claim is made for Claude for Google Workspace, its beta add-on for Docs, Sheets and Slides.